**Q: I'm going through Model Context Protocol SEPs looking for anything that touches security. Is there something in the leadership succession one, or can I skip it?**

You mean SEP-2085, "Governance Succession and Amendment Procedures," created on 2025-12-05. It states that it has no direct security implications, and it is a Process SEP concerned with how the MCP project is governed. It does name one indirect benefit: clear succession procedures help security by ensuring the project always has continuous, responsible stewardship, and that stewardship covers security-related decisions. The SEP is Final and preserved as a record of the accepted design, so refer to the current MCP specification and its changelog for authoritative protocol requirements.